**We never set a downtime rate. Could Claude give me a ballpark industry figure for what this stoppage cost?**

No. When no rate is on file, the breakdown-diagnosis skill in Anthropic's Claude for Manufacturing plugin allows no dollar-per-hour figure of any kind, whether a typical one, a range, or an example of what not to use. Its reason is that "A benchmark named in order to reject it is still the number that gets used." The skill tells Claude to say the rate is not set, report the downtime in minutes and hours, and name the two ways to set a rate. One is `MFG_DOWNTIME_COST_PER_HOUR`. The other is the plant profile, which you change by saying "update our downtime cost."